# Questions and Answers for Reviewers of a dcf-model Workbook

These answers describe what the dcf-model skill in Anthropic's financial-services repository instructs Claude to do when building an Excel discounted cash flow (DCF) model.

**How can a reviewer tell where a typed-in number came from?**
Each hardcoded value must carry a cell comment, a rule inherited from the xlsx skill. The format is "Source: [System/Document], [Date], [Reference], [URL if applicable]". The skill marks the timing as critical: comments are written as cells are created and are not deferred to the end.

**Why do some figures appear in parentheses or as a dash?**
Parentheses mark negative numbers, using `(#,##0)` instead of a minus sign. A dash marks a zero, produced by a number format such as `$#,##0;($#,##0);-`.

**In what order does the income statement run?**
It begins with Revenue and Gross Profit. Operating expenses follow as S&M (sales and marketing), R&D (research and development) and G&A (general and administrative), each projected as a percentage of revenue. Gross profit less total OpEx gives EBIT, EBIT multiplied by the tax rate gives taxes, and EBIT less taxes gives NOPAT (net operating profit after tax).

**What guards against misaligned references in the free cash flow build?**
Claude is told to check, before writing formulas, that row numbers match the actual layout and that references reach the correct assumption rows. Testing happens immediately after a formula is created, and a single column is tested before it is copied across.

**Where is the final answer?**
The valuation summary holds it. Enterprise value comes from the summed present values of free cash flows plus the present value of terminal value, and equity value is that figure minus net debt. Shares outstanding, implied price per share, current stock price and implied upside/(downside) are listed last.